**Q: New to Claude Code here! I have one hook my whole team should get, one I want in every repo I touch, and one that's just my experiment in this project. Do they all go in the same file?**

No, each belongs in a different file, because the place where you define a Claude Code hook determines its scope.

- **Team hook:** `.claude/settings.json`. It covers a single project, and you can commit it to the repo to share it.
- **Every-repo hook:** `~/.claude/settings.json`. It applies to all your projects and stays local to your machine, so it isn't shareable.
- **Personal experiment:** `.claude/settings.local.json`. It covers a single project and isn't shared. The file is gitignored when Claude Code saves a setting to it.

Hook entries merge across settings levels, so all three files can contribute hooks at once.